**Questions about the Dialog expiry and Editor mode rows in Claude Code's `/config`**

*What does the Dialog expiry row change?*
It writes the `dialogExpiry` key to your user settings. That key is the deadline for dialogs Claude Code forwards to a remote client, for instance a Remote Control or SDK host, and for the dialog that asks you to approve a held cross-session message.

*Why is the row missing on my machine?*
There are two causes. The row first appears in Claude Code v2.1.232, although the key itself works from v2.1.224. Claude Code also hides the row as long as managed settings or the `--settings` flag set `dialogExpiry`.

*Will the deadline cancel a permission prompt?*
No. Permission prompts have their own flow, as do `AskUserQuestion` questions, and `dialogExpiry` governs neither.

*My turn ended while a Fable usage-credits consent prompt was waiting. Is that related?*
It can be. On Claude Code v2.1.236 or later, the deadline also covers that mid-session prompt in some sessions, and Claude Code ends the turn when it goes unanswered. Other dialogs under the deadline behave differently: Claude Code cancels them and carries on with their no-action default.

*What does the Editor mode row change?*
It saves `editorMode` to user settings, selecting the key bindings for the input prompt. `"normal"` is the default and means standard bindings, while `"vim"` provides vim-style editing with NORMAL, INSERT and VISUAL modes.

*Can both keys go in a project file?*
Only `editorMode` can, since any settings file accepts it, as in `{"editorMode": "vim"}`. The scope of `dialogExpiry` is user or managed settings.